While setting up a build, Tomás told Claude Code's sandbox to always let commands reach a package mirror. The setup is finished, he wants that site blocked again, and he is halfway through a long session in his terminal that he would rather not quit and reopen.

He can remove the permission in place. The "always allow" answer for a sandbox site has a rule that appears in `/permissions`. Claude Code 2.1.353 (December 18, 2026) changed it so that the allowance ends as soon as that rule is deleted, with no restart required. Tomás runs the command and deletes the mirror's rule:

```text
/permissions
```

The change was stated for foreground sessions, so he should count on the immediate effect only in a foreground session like the one he has open.